**Reference card: reading the `diagnostics` field in Claude API responses**

Cache diagnostics asks the Claude API to compare a request with its predecessor and report where their cacheable prefixes differ, which removes the need to log payloads. Some platforms lack the feature, and it does nothing until a client opts in. Opting in means attaching a `diagnostics` object to every request without exception: `previous_message_id` is `null` for the first call and holds the prior response's `id` for each call afterwards.

| Response shows | Was a comparison made? | Meaning | Next step |
|---|---|---|---|
| `diagnostics.cache_miss_reason.type` naming model, system, tools or message history | Yes | The two requests diverged in that part | Inspect the code that builds it |
| `diagnostics: null` | Yes | No divergence ahead of the last breakpoint | Confirm the hit in `cache_read_input_tokens` |
| `{"cache_miss_reason": null}` | Not yet | The comparison wasn't ready | Look at the following turn |
| `previous_message_not_found` | No | Nothing to compare against | Check the three usual causes below |
| `unavailable` | No | No comparison result | Draw no conclusion about the prefix |

A breakpoint is a block marked with `cache_control`, the position up to which the prompt is cached.

**Usual causes of `previous_message_not_found`.** The earlier request omitted the `diagnostics` object, it ran in a different workspace, or it is too old.

**The two nulls differ.** A null `diagnostics` value is a finished verdict that the requests match up to the last breakpoint, yet it says nothing about whether tokens were served from cache. A null `cache_miss_reason` inside an object is no verdict at all, only a sign that the answer was late.